Sealed Safety Data passes through two encryption steps when a Claude Platform workspace has both customer-owned storage and a customer-managed key (CMEK). First, Anthropic encrypts the content under the CMEK, the key you hold in your key management service, and then writes it to your bucket. Second, your storage service encrypts the stored object under the bucket's key. After the CMEK stops working, Anthropic is unable to decrypt that stored content, regardless of what happens to the bucket's key.